**Finding ids of files that Claude's code execution generated (Java)**

*Claude ran some code and wrote a file, but I can't spot a file id in the response. Where is it buried in the Java types?*

In the Claude API Java SDK, the ids sit a few levels inside the tool result blocks. For each content block of the response, named `block` below, follow these steps:

1. Call `block.bashCodeExecutionToolResult()` to reach the result, `r`.
2. Call `r.content().bashCodeExecutionResultBlock()`.
3. Call `.content()` on that result block.
4. Read `.fileId()` from each item.

Check `block.codeExecutionToolResult()` too, so that you are not looking at the bash result alone. Generated files are non-beta, which means the request uses `client.messages()`. With an id in hand, `client.files().download(fileId)` fetches the file.